Say a nightly script was given a 7-day Developer API key for the Claude API, and after the week is over its calls are rejected. The key has passed its expiration, so the script needs a freshly created replacement from the Claude Console. Reviving the lapsed key isn't an option; you can delete it and nothing more. The response that such a request gets is a 401 `authentication_error`, and an expired key is one of the causes to check when that error appears.